**Where to browse Claude's connectors**

An Owner on a Claude Team or Enterprise plan who wants to look through available connectors goes to claude.ai/admin-settings/connectors, the page labeled **Organization settings > Connectors**. Someone browsing just for their own account visits claude.ai/customize/connectors instead. Connectors are MCP servers that link Claude to apps and services, and both addresses lead to the catalog that lists them, the Connectors Directory.